**Setting Claude to converse aloud in a chosen language**

A person who wants spoken conversations with Claude in Spanish, Hindi or another supported language (each in beta, apart from English) can set this in the app's settings. In a browser or on desktop, the choice is Voice > Spoken language inside Settings > Capabilities, with Voice > Language inside Settings > General as the place to look when Capabilities shows no Voice entry. On mobile, Settings > Voice and dictation holds the option, which is labeled "Language" and appears under Voice mode.